The Claude Code command-line tool applies its Claude for Government Config settings at two points: when it starts up, and on an hourly poll. Config settings are the values that tenant administrators and organization owners set under **Settings > Config** in the admin portal, and administrators do not need to push them to members' applications.